**When a customer sends only text specs**

An RFQ email may describe a Ø0.500 in through-bore, attach no drawing and state no tolerance. With no drawing revision to price to, the result can only be a ROM (an estimate that is not a firm quote), and the missing tolerance must be recorded. The claude-for-manufacturing plugin's geometry estimate contract handles this case as path A. The `drawing_revision_priced_to` field is null, the model's `origin` is `built_from_text`, features are marked `reading_basis: from_text`, and the gap is entered in `unreadables`:

```yaml
unreadables:
  - { what: "bore tolerance", where: "rfq email, para 3", why: "no tolerance stated and no drawing; a firm price depends on it" }
```